Suppose an agent produces a report in a self-hosted Claude Managed Agents environment (beta). The worker will not upload the report, so look for it where the agent saved it, typically beneath the working directory. Nothing in the self-hosted session's system prompt tells the agent to copy final deliverables to a standard location. That copy instruction is part of the system prompt on Anthropic's cloud sandboxes, and the directory it names, `/mnt/session/outputs`, is absent from self-hosted ones.